Saving a raw Zoom video frame on Linux means writing three planes in order, since the frame is I420 (YUV 4:2:0) contiguous planar data. With dimensions taken from `GetStreamWidth()` and `GetStreamHeight()`, Y occupies width × height bytes, and U and V take (width/2) × (height/2) bytes apiece:

```cpp
int width = data->GetStreamWidth();
int height = data->GetStreamHeight();
yuvFile.write(data->GetYBuffer(), width * height);
yuvFile.write(data->GetUBuffer(), (width/2) * (height/2));
yuvFile.write(data->GetVBuffer(), (width/2) * (height/2));
```

In the Zoom plugin's Raw Recording guide, these lines sit inside `onRawDataFrameReceived(YUVRawDataI420 *data)`, overridden in a subclass of the Zoom SDK's `IZoomSDKRendererDelegate`.